**Checklist: authentication settings for a Claude Code gateway or Google Cloud rollout**

An administrator preparing Claude Code for a cloud gateway, or for teams that use Google Cloud credentials, can work through this list. Managed settings are those the organization deploys. User settings live in `~/.claude/settings.json`, project settings in `.claude/settings.json`, and local settings in `.claude/settings.local.json`.

- [ ] **Login method chosen.** `forceLoginMethod` restricts login to claude.ai, Claude Console or a cloud gateway. All four kinds of settings file accept it.
- [ ] **Gateway address set.** The login screen connects to the URL given in `forceLoginGatewayUrl`. Place it in managed settings or in each person's user settings, because project and local files are outside its scope.
- [ ] **Network range checked.** If the gateway is on public IPv4 space that the organization uses internally, deploy `gatewayInternalNetworks` so that `/login` can reach it. Only managed settings can carry this key.
- [ ] **Startup behavior decided.** `forceRemoteSettingsRefresh` blocks startup until a fresh fetch of server-managed settings has completed. It matters in sessions that fetch those settings, and it is another managed-only key.
- [ ] **Google Cloud refresh arranged.** Teams that rely on Google Cloud credentials can have them refreshed by their own command through `gcpAuthRefresh`. Any settings file may hold it, so a team does not need a managed deployment for this item.

Of the five keys, two require managed settings, one allows user or managed settings, and two can go in any file.